Equity research, investment banking/M&A, corporate development and sales/business development are four distinct audiences for a company one-pager, and each gets its own version from the tear-sheet skill in the partner-built S&P Global plugin (anthropics/financial-services on GitHub). The company being profiled can be either public or private. If a request leaves the audience open, the skill's instruction to Claude is to ask the user.